Smartsheet outlined three next steps for its Claude deployment in its case study. The company said it was expanding its MCP server, which connects Claude to Smartsheet, toward parity with what users can do inside the product. It was growing its internal connector ecosystem from five to more than 20, and its engineers were deepening agent-first workflows across 52 teams. Ravi Soin, Chief Information & Security Officer, said: "The endgame is simple: every corporate system, reachable through Claude. MCP is how we get there."